**One header script for several MCP servers**

Several MCP (Model Context Protocol) servers can share one header-generating script in Claude Code, as these two entries do through `headersHelper`:

```json
{
  "mcpServers": {
    "internal-api": {
      "type": "http",
      "url": "https://mcp.internal.example.com",
      "headersHelper": "/opt/bin/get-mcp-auth-headers.sh"
    },
    "my-server": {
      "type": "http",
      "url": "https://mcp.example.com/mcp",
      "headersHelper": "/opt/bin/get-mcp-auth-headers.sh"
    }
  }
}
```

The script learns which server it is running for from its environment. It finds the server's name in `CLAUDE_CODE_MCP_SERVER_NAME` and the server's URL in `CLAUDE_CODE_MCP_SERVER_URL`. Only for a server that a plugin provides, the plugin's root directory is also available, in `CLAUDE_PLUGIN_ROOT`.